**Q: Our API gateway rejects anything without `Authorization: Bearer`. MCP Events webhooks are HMAC-signed, so they should get through, right?**

No. In the MCP Events extension (SEP-3415, created 2026-10-05, status Final), the HMAC signature on a webhook delivery is checked by application code after the request has been routed. Your gateway stops the request before that point. The same limit applies to a cloud endpoint that requires a platform-issued identity token and to an mTLS-only mesh.

For these deployments, point the callback URL at a forward proxy that you, the tenant, control. The proxy gives the MCP server a public endpoint, terminates HMAC, and then re-authenticates to your downstream services with whatever mechanism your internal network requires.